**Getting Claude's reply as a single string in Python**

Printing or splitting a reply calls for one plain string, while the Anthropic Python SDK returns the reply from `client.messages.create` as a series of blocks. The way to bridge the two is to filter for text blocks and join their text, leaving out any block of another type. The April 10, 2024 Claude Cookbook notebook on Deepgram and interview questions does so by checking `block.type == "text"` across `response.content`:

```python
# Join the text of each TextBlock into a single string
content = "".join(block.text for block in response.content if block.type == "text")
```